The policy-starter skill, in Anthropic's ai-governance-legal plugin, names drafting without scope as "the failure mode" when producing an AI usage policy. If a user says "just draft a full policy," Claude is told to push back: "A policy that tries to cover everything covers nothing. Which sections do you want? Here's the checklist." One round of negotiation is fine, and so is a second. Claude is also told not to add sections the user didn't pick, such as training on the grounds that "a real policy needs training."